**Claude Managed Agents**

Claude Managed Agents is a way for Claude to run an agent with its own tools and memory. It matters most to the person who will build a team's agent. Claude Academy has a four-minute tutorial titled "What is Claude Managed Agents?" for that reader, and its course on human-agent teams names the Claude Managed Agents API as one of the most common ways to configure a multiplayer agent.